**Q: Is there an API that shows what custom instructions people in our organization have saved for Claude?**

Yes. The Claude Compliance API has an endpoint that lists the personal preferences of an organization's current members:

```
GET /v1/compliance/organizations/{org_uuid}/user_preferences
```

Replace `org_uuid` in the path with your organization's UUID. The preferences it returns are each member's "Instructions for Claude" text and their "Global instructions" text for Cowork, Claude's desktop agent. The endpoint is in beta, and it answers only for Enterprise organizations. A Console organization or one on the Team plan gets a 404.